A records clerk in a newly merged bureau types her address at `sub.example.gov` into the Claude for Government sign-in page and reads: "We couldn't find an organization for that email." Her colleagues at `example.gov` get in without trouble.

That message means the address's domain is not a verified domain of any active tenant. A subdomain counts as a separate domain, so verifying `example.gov` doesn't cover her address. A tenant administrator fixes this under **Domains** on the Identity and access page: enter the domain in **Claim a domain**, click **Claim**, publish the DNS TXT record shown, and click **Verify now** once the record is live.

The same message has a second cause. Until Anthropic finishes setting up the tenant, everyone sees it. If no administrator can sign in, the agency should contact its Anthropic representative.